`UpdateMemoryStore` is the AWS IAM action on Claude Platform on AWS that governs writes inside a memory store. Creating, updating, or deleting a single memory and redacting a memory version map to it, and not to `CreateMemoryStore` or `DeleteMemoryStore`:

```text
POST   /v1/memory_stores/{id}/memories
POST   /v1/memory_stores/{id}/memories/{id}
DELETE /v1/memory_stores/{id}/memories/{id}
POST   /v1/memory_stores/{id}/memory_versions/{id}/redact
```

A deny on `aws-external-anthropic:Delete*` consequently leaves memory deletion and version redaction allowed, and a deny on `aws-external-anthropic:Create*` leaves memory creation allowed.